**HS256 OK for Claude Platform OAuth client assertions?**

No. `auth.claude.com` rejects the HMAC algorithms `HS256`, `HS384` and `HS512`, and it rejects `none` too. In the Claude Platform OAuth beta, the client assertion (the JWT that your identity provider signs to authenticate your app) has to use one of nine algorithms:

* `RS256`, `RS384`, `RS512`
* `ES256`, `ES384`, `ES512`
* `PS256`, `PS384`, `PS512`

Workload Identity Federation uses this same list. Anything outside it is refused, so check which algorithm your identity provider signs with and switch it to one of the nine if needed.